**Spend cap: required of approvers until the app goes live**

A spend cap is a value that the approving person sets for your app during Linked billing approval. Linked billing, part of the Claude Platform OAuth beta, lets a customer's Claude organization pay for Claude API requests that your back end sends. For as long as your app isn't live, the cap is mandatory. It comes on top of the usual actions on the approval page, which are selecting the organization to link and approving.